**I heard the Fund Admin plugin for Claude comes with six skills. Is that right, and what are they called?**

Yes, Fund Admin includes six skills. Their names and jobs are:

- `accrual-schedule` builds the period-end accrual schedule and drafts journal entries.
- `break-trace` finds the root cause of a reconciliation break.
- `gl-recon` reconciles the general ledger (GL) to the subledger.
- `nav-tieout` ties a limited partner (LP) statement to the fund's net asset value (NAV) pack.
- `roll-forward` builds a roll-forward schedule for a balance-sheet account.
- `variance-commentary` writes flux commentary for P&L and balance-sheet lines over threshold.

Together they make up the plugin's set of fund administration and finance ops skills in the Claude plugin marketplace.